Two claude.ai projects owned by different teams can still land in the same cost total. If one is marked `research` and the other `legal` under `team`, yet both show `CC-4410` under `cost_code`, grouping by `cost_code` combines them and leaves a `CC-2075` project apart. A project can't hold two codes in the same category, though it may be labeled in many categories. That rule, one value for each tag key, governs Claude Enterprise project tags (beta).